Before recommending automated reviews to his team, a tech lead named Dmitri wants evidence. The repository has a history of bugs that were fixed after release, and he wonders which of them a review would spot. He has also drafted new review rules and doesn't want to merge them untested.

Claude Code covers both needs with one command:

```text
/eval-builder
```

Its first use is finding out which of a repository's past bugs are caught by `/code-review`, the command that looks for correctness bugs in a branch's changes. Its second use is testing a change to `REVIEW.md`, the file that holds project rules for reviews to follow, before that change is merged. Dmitri can run `/eval-builder` to measure the reviews he gets today, and again to try his drafted rules.